**Q: What does `dangerouslyAllowBrowser` in Claude's TypeScript SDK actually do?**

Setting it to `true` makes the TypeScript SDK send this header:

```
anthropic-dangerous-direct-browser-access: true
```

A request that goes straight from a browser to the Claude API is a cross-origin (CORS) request, and the API accepts one only when that header is included.

Two warnings apply. First, anyone who uses the page can read a key in its code, so the usual design keeps the credential on your back end. The TypeScript SDK guide's "Runtime support" section covers cases where exposing a key is acceptable. Second, some organization and workspace settings, including legacy zero data retention (Legacy ZDR) and HIPAA readiness, block browser requests even when the header is present.